**Sixty seconds for a slow local server to connect**

A local MCP (Model Context Protocol) server that needed more than 30 seconds to start used to run past Claude Code's connection window. On January 5, 2027, Claude Code version 2.1.359 doubled that startup allowance to 60 seconds. Two cases were left out of the change: setting `MCP_TIMEOUT` yourself, and passing `--mcp-config` in `-p` and SDK runs.